`disableBundledSkills` is a boolean managed-configuration key of Claude Desktop on 3P (third-party mode), supported since version 1.15962.0. It disables the skills and workflows that come bundled with Claude Code, such as deep-research. The key is meant for deployments where WebFetch/WebSearch aren't available, and the app names it "Disable bundled skills and workflows."

```json
{
  "disableBundledSkills": true
}
```